Serving as an ambassador for a company whose core business competes with Anthropic's is something Anthropic asks its local community leaders not to do at the same time. When an applicant can't tell whether another role falls under this request, the step to take is to raise it in the application, after which Anthropic follows up. The request applies to the Claude Community Ambassadors program.